**Both values of `stop_details.resumption.type` look cryptic to me. What does each one tell my client to do?**

On a Claude API request that enables Resumable Messages (beta, header `resumption-2026-10-08`), that field tells you whether another model can take over the turn that was refused. The value `available_on_other_model` arrives with a `token`, and you send that token on a retry to hand the turn to a different model. The value `unavailable` means no other model can take over, so there is no handoff to attempt.

One rule is the same on both branches: don't run any tool calls that appear in the refused response. Put that check ahead of the branch on `type`, so that neither path reaches your tool executor.